Not every `400` from `/v1/organizations/webhooks` points to a bad field in the request body. The status also appears when the organization lacks the place where Anthropic stores its endpoints. For organization webhooks, a beta feature of the Claude API managed through the Admin API, that place is the default workspace, and a request from an organization that has none is rejected with the `400`.